Noor keeps opening a full Claude Code session, typing `/tally`, reading one line and quitting, just to confirm that her custom command still responds. She wants a single shell command for that check.

Claude Code's non-interactive mode handles it. Her command comes from a mod named `first-mod`, a plugin whose code registers `/tally` and reports how many tool calls Claude has made. Mods need Claude Code v2.1.287 or later. She passes the slash command to `claude -p` and adds `--plugin-dir`, which loads the plugin directory for that one session without installing it:

```bash
claude -p "/tally" --plugin-dir ./first-mod
```

The run prints the command's text with the plugin's name in front:

```text
first-mod: Claude has made 0 tool calls since this mod loaded
```

The count is `0` because Claude has used no tools since the mod loaded in that run.